Reviewing a pull request from several angles at once is the job of a plugin that bundles 6 review agents, each assigned its own aspect of code quality. That plugin is PR Review Toolkit, published in the anthropics/claude-plugins-official repository on GitHub. The command that puts multiple of these specialized agents to work in one comprehensive review is `/pr-review-toolkit:review-pr`, and its definition lives at `plugins/pr-review-toolkit/commands/review-pr.md`.